Copying a label name from a planning email, a developer at a law-practice software vendor asks for Claude spend grouped by `practice_area`. The request comes back with `400`.

Two grouping mistakes produce that status in the Usage and Cost Analytics API, whose reports by project and project tag are in beta (header `analytics-usage-cost-2026-08-24`). The first is grouping by a tag key that the organization hasn't created. He can rule it in or out by comparing his key with the tag's name on the tags page in claude.ai, https://claude.ai/admin-settings/tags.

The second is breaking one of the limits on grouping by project or project tag. In that case the error message states the limit, so he should read the message and change the request to fit within it.